A student intern combines a table of users with a table of events for the first time. Both tables contain `user_id`, and the database answers that it cannot tell which one she means.

This is an ambiguous column error. The rule that the `sql-queries` skill in Anthropic's Data Analyst plugin gives Claude is to always qualify column names with a table alias in JOINs. An alias is a short name assigned to a table within a query, and placing it before a column states which table the column belongs to. The skill's own example uses `u` for `base_users` and `e` for `events`:

```sql
SELECT
    u.user_id,
    u.plan_type,
    COUNT(DISTINCT e.session_id) as session_count,
    SUM(e.revenue) as total_revenue
FROM base_users u
LEFT JOIN events e ON u.user_id = e.user_id
GROUP BY u.user_id, u.plan_type
```

Every column carries its prefix, including columns other than the shared `user_id`.